**Does anyone have a copy-paste curl command for a role's permissions? I'm new to Anthropic's admin endpoints and just want to see something come back in my terminal before I write real code.**

For a Claude Enterprise organization, this command lists the permissions that an RBAC (role-based access control) Role grants through the Claude API:

```bash
curl https://api.anthropic.com/v1/organizations/rbac_roles/$RBAC_ROLE_ID/permissions \
    -H 'anthropic-version: 2026-10-21' \
    -H "Authorization: Bearer $ANTHROPIC_API_KEY"
```

Set two shell variables first: `RBAC_ROLE_ID` for the role's ID and `ANTHROPIC_API_KEY` for your key. The command sends a GET request with two headers, one for the version and one for authentication. Without a `limit` query parameter, a page holds 20 items. The RBAC Roles API isn't available to organizations other than Claude Enterprise ones.